A refresh token is what a Sign in with Claude app asks for when it will need a new ID token later. The request belongs in Step 1, the moment your back end sends the user to the authorization endpoint at `https://auth.claude.com/oauth/authorize`. It is one of the cases that alter that step in this Claude Platform beta.